**"Skill names must be non-empty strings". What causes this in the Claude Agent SDK?**

One of the entries in your `skills` list is an empty name, as in `["pdf", ""]`. The `skills` option on `query()` lists the skills Claude may invoke, and an empty entry gets the list rejected before the Claude Code process starts. Remove the blank entry to fix it.

The wording differs by one character between languages. The TypeScript SDK throws an `Error` reporting `Skill names must be non-empty strings.` with a trailing period, while the Python SDK raises `ValueError` reporting `Skill names must be non-empty strings` without one. The check wasn't run before TypeScript 0.3.221 or Python 0.2.129. An empty list, `[]`, is different: it's a supported value that lets Claude invoke no skills.